Two teams at a bicycle-sharing company disagree. The log team's archive says nothing happened to a security setting this week, while a live query shows a fresh sign-off. Both can be reading their data correctly.

On Claude Platform, the Compliance API offers two views of Security posture. The Activity Feed reports attestation activities (sign-offs on security controls), but it can deliver an activity late. The Security posture endpoint returns current results, but it keeps no history. Either source can therefore show a change that the other does not.

The fit is the Security posture daily check: once a day, compare the attestation activities stored in your security information and event management (SIEM) system with the endpoint's current results. The comparison finds what the SIEM store lacks and shows which mismatches need a person. An integration that only reports current results does not need the check.